Claude Security is described by Anthropic as "Built for security teams, used by Anthropic." The company names security teams as the product's intended users and says that it uses the product itself. Claude Security scans a codebase with Claude Mythos 5.1, validates the findings, and suggests patches that require human review and approval.